A reporting engineer notices two oddities in his dashboard of artifacts created with Claude. Requests for today return an error, and a count he stored on Tuesday differs slightly when he fetches the same day again on Friday.

Both are expected with Get Artifact Activity, the beta Claude API endpoint `GET /v1/organizations/analytics/artifacts`. Its data is typically available with a 1-day lag, and the lag varies by query. When the `date` parameter is too recent, the error names the latest available day, so he can read that day from the error and request it instead. Figures may also be revised by a few percent over the following days. To keep his stored numbers current, he can re-request recent dates for several days and overwrite the earlier rows, and label the newest days on the dashboard as provisional.